**Q: To cut latency, I'd like to fire each browser action the moment it shows up in the stream. Is that how streaming is meant to work with Claude's browser use tool?**

Hold off until the turn ends. In a streamed Messages API response that uses `browser_toolset_20260801`, each member's `input` (the parameters for one action, such as the `url` for `navigate`) arrives as a single complete `input_json_delta`. It isn't delivered in fragments. Your application should wait for the turn to finish before running the batch, meaning the set of member calls in that turn. Once the turn is complete, run the calls sequentially in the order they appeared and return one `tool_result` for each, with `toolset_name` echoed.